**`httpx.AsyncClient` inside an `@tool` handler**

`httpx.AsyncClient` is the client that the Claude Agent SDK workshop (`anthropics/agent-sdk-workshop`, Python) uses to back a tool with a real HTTP API. The handler sends the query as the `q` parameter, authenticates with a bearer token from the `KB_API_KEY` environment variable, parses the JSON response and returns it through the workshop helper `_text_result`. This body takes the place of the mock one, which called `_load("knowledge_base.json")` and matched article titles. The URL is a placeholder, and `format_results` formats the parsed results.

```python
query = args.get("query", "")
async with httpx.AsyncClient() as client:
    resp = await client.get(
        "https://your-kb.example.com/api/search",
        params={"q": query},
        headers={"Authorization": f"Bearer {os.environ['KB_API_KEY']}"},
    )
    results = resp.json()
return _text_result(format_results(results))
```